Marisol runs a small catering business and plans her menus with Claude Duet on her phone. At her desk she keeps it in a browser tab that gets lost among supplier websites, and she would rather have it in a window of its own.

Claude Duet for Mac is the desktop app that fits. It gives Claude Duet its own window and uses the same account, chats, and tasks as the phone and the web, so the menu chat Marisol began on her phone is there once she signs in on the Mac.

Her plan has to support it. The app is available on Pro, Max, Ultra, and Team plans, and on Enterprise plans in the private beta. It also needs a Mac with Apple silicon and macOS 26.5 or later.